Leila manages a product budget at a market research firm. A developer proposes switching to Anthropic's newer web search tools, and she asks for one headline number on quality and one on token use.

Anthropic published both on February 17, 2026. It evaluated web search on Claude Sonnet 4.6 and Claude Opus 4.6 with and without dynamic filtering, the feature in which Claude writes and runs code to filter search results before they reach the context window. No other tools were enabled. Across two benchmarks, BrowseComp and DeepsearchQA, dynamic filtering improved performance by an average of 11% while using 24% fewer input tokens. These are Anthropic's own averages over those two models and two benchmarks. Leila should note that the 24% figure counts input tokens only; price-weighted tokens fell for Sonnet 4.6 but rose for Opus 4.6.